**Protecting against a repeat of a fixed fault**

After a fix ships, the same request could still lead an agent into the same mistake. The AI-native SDLC playbook guards against this in Stage 6 (Maintain) by replaying the request that caused the trouble and checking the result. Its worked case uses the prompt "Customers say the claim status panel feels stale. Make it feel live." and counts the run as failed when the status panel no longer caches. This replay, added once per incident at the time the fix ships, is the incident's eval.